**`{model}` in a fallback credit error**

`{model}` stands for the retry's model in this error from Claude's fallback credit beta (`fallback-credit-2026-07-01`):

```text
fallback_credit_token: is not valid for model `{model}`
```

The error means that the named model is not a permitted fallback for the refusal that issued the token. Permission is judged for that particular refusal. Two fixes exist: send the retry to one of the permitted fallback models, or stay with the chosen model and drop the token.